On a real-estate listings tool written in TypeScript, Claude fills in search forms on partner sites. One form submitted to a host outside the approved list, and the check on pages Claude opens never fired.

That check is the `urlPolicy` option of the browser toolset, a beta class in the Anthropic TypeScript SDK. It sees only the URL in a `navigate` call, and a form submission is not one. The driver, the developer's code that operates the browser, can check such requests through Playwright's request interception. Inside the driver class, a route on the Playwright browser context tests each request it sees:

```typescript
await context.route("**/*", (route) =>
  isAllowed(route.request().url()) ? route.continue() : route.abort("blockedbyclient")
);
```

`isAllowed` is the developer's own function that `urlPolicy` also calls, so both checks share one rule set. WebSocket handshakes, service-worker requests and redirect hops do not reach this hook.